`CMA_GIT__MAX_PUSH_BYTES` is the environment variable for `git.max_push_bytes`, which a self-hosted Claude Managed Agents server uses as the size limit for a single Git push. The value counts bytes. Left unset, it is `2147483648`, or 2 GiB. An operator can choose another number, provided that it is at least `1048576`, the minimum for this setting.